To make long answers feel lively, a gardening-advice app waits for Claude's complete reply and then fakes a typewriter effect. Users still sit through the whole wait before the first letter appears, and the C# developer wants output that really arrives piece by piece.

Streaming methods in the Anthropic C# SDK provide that. Such a method returns a stream of response chunks, and each chunk can be processed as soon as it arrives instead of after the full response is done. These methods generally correspond to SSE (server-sent events) or JSONL responses.

They are easy to spot by name. A streaming method always carries the `Streaming` suffix, and this holds even when the method has no non-streaming variant. For sending messages, the pair is `client.Messages.Create` and `client.Messages.CreateStreaming`, so the gardening app switches to the second one and handles chunks as they come.